**Background subagents and long shell commands in Claude Code**

Background subagents in Claude Code were changed in version 2.1.318 (November 4, 2026) to move a shell command to the background once it has run for 3 minutes. The change applied on all providers. Its purpose was to keep the prompt cache from expiring while the command is still running.